**Do I need a top-tier model to use uploaded files?**

*I prototyped on `claude-opus-5-6` and want to try `claude-haiku-5-5`. Is the Files API gated by model?*

No. Claude's Files API is available on every model, including both of those. Wherever a platform lists the Messages API or Managed Agents as supporting files, the support covers all models. What varies is the platform: Microsoft Foundry (hosted on Anthropic) lists only the Messages API, while the Claude API, Claude Platform on AWS, and Claude Models on Google Cloud (Anthropic managed) list both.

File type is the one thing to check. A `file_id` in a Messages request works on models that support that type of file. All current Claude models support images; confirm model support separately for PDFs and for file types used with the code execution tool.